# Design Note: One Fallback Policy for Claude Fast Mode Across SDK Languages

**Goal.** Services in several languages call Claude in fast mode (`speed: "fast"`). After a refusal, client-side fallback (SDK middleware that resends the request to another model) should retry at standard speed. The policy is that every fallback entry carries a null `speed`.

**Reference implementation (Python).** A refused Claude Opus 5.5 request moves to Claude Opus 4.8 at standard speed, and `response.model` records which one answered.

```python
from anthropic import Anthropic, BetaRefusalFallbackMiddleware

client = Anthropic(
    middleware=[
        BetaRefusalFallbackMiddleware([{"model": "claude-opus-4-8", "speed": None}]),
    ],
)

response = client.beta.messages.create(
    model="claude-opus-5-5",
    max_tokens=1024,
    speed="fast",
    messages=[{"role": "user", "content": "Explain stack canaries."}],
)
print("Served by", response.model)
```

**Writing null elsewhere.** The Python entry is `{"model": model, "speed": None}`. TypeScript and Ruby look much the same: `{ model, speed: null }` and `{model: model, speed: nil}`. Two SDKs use `BetaFallbackParam`: PHP writes `BetaFallbackParam::with(model: $model)->withSpeed(null)`, and C# writes `new BetaFallbackParam(model) { Speed = null }`. Java passes an empty optional with `.speed(Optional.empty())`. Rust uses `Nullable::Null`. Go sends the null through extra fields, as `ExtraFields: map[string]any{"speed": nil}`.

**Platform exception.** Services on Microsoft Foundry need a further rule, because fast mode there comes with separate model IDs. Each fallback must name a deployment of a different model without `-fast`, whether the middleware or hand-written code performs the retry.